A coding agent, an analytics tool, a contract review tool for legal teams, and a research tool for financial teams are the examples Anthropic gave of Claude Platform products whose makers can extend zero data retention to eligible customers. The company that builds the product is the one making the offer. Anthropic's name for what it offers is EFS ZDR, short for Enterprise Frontier Safeguards zero data retention, in public beta from December 17, 2026.